A junior developer sees `does not contain scopes:[...]` from Zoom and is about to tick a handful of permissions that sound related, hoping one of them works.

The Zoom plugin's Token and Scope Troubleshooting guide tells her not to: "Do not guess scopes." The Zoom plugin is a partner-built Claude plugin in Anthropic's knowledge-work-plugins repository, and scopes are the permissions a token carries. Scope errors are specific to each endpoint, so the guide's step is to map the failing endpoint to its required scopes using the references.

It names two places to look. The `zoom-rest-api` references cover the endpoint itself and the scopes it needs. The file `general/references/authorization-patterns.md` covers RBAC (role-based access control) and scope validation strategies. She finds her endpoint in the first and adds the scopes listed there.